A logistics startup has two products: a shipment Q&A bot that calls the Messages API, and a dispatch agent planned for Managed Agents. Both repeat long instructions, and the team is choosing where to run them while keeping repeated text cheap.

Prompt caching, which reuses a stored prompt prefix to reduce cost and processing time, covers both products on three platforms: the Claude API, Claude Platform on AWS, and Claude Models on Google Cloud (Anthropic managed). On each of them, the status depends on the API. It is available in the Messages API and in beta in Managed Agents, and both apply to all models.

Setup differs between the two. The Q&A bot opts in by adding `cache_control` at the top level of its request or on content blocks. The dispatch agent needs no opt-in, since caching is always on in Managed Agents.